Three parts of a weather-briefing service need Claude API response bodies in different forms. An archiver wants bytes in chunks, a test wants decoded JSON, and the main app wants an ordinary message object. All three check the headers first.

With `.with_streaming_response` in the Anthropic Python SDK, the body stays unread until a reading method is called, so each part picks its own:

* All at once: `.read()`, `.text()`, or `.json()`
* In pieces: `.iter_bytes()`, `.iter_text()`, or `.iter_lines()`
* As the object that the method returns: `.parse()`

The archiver loops over `.iter_bytes()`, the test calls `.json()`, and the app calls `.parse()`. A `with` block is required so that the response is reliably closed.

```python
from anthropic import Anthropic

client = Anthropic()
with client.messages.with_streaming_response.create(
    max_tokens=1024,
    messages=[{"role": "user", "content": "Explain a cold front"}],
    model="claude-opus-5-6",
) as response:
    print(response.headers.get("request-id"))
    message = response.parse()
```